A new hire at a fitness-class startup has been asked to look over the app's embedded Zoom sessions before a senior engineer gets involved. She doesn't know where to begin or what comes next.

The Zoom plugin for Claude includes a Meeting SDK React Native preflight runbook, intended for use ahead of deep debugging, and it numbers its steps from one to eight:

1. Confirm the integration surface, meaning which kind of Zoom integration this is.
2. Confirm the required credentials.
3. Confirm the lifecycle order.
4. Confirm event and state handling.
5. Confirm cleanup and upgrade posture.
6. Run the quick probes.
7. Consult the fast decision tree, which maps symptoms to causes.
8. Check the source checkpoints, which are the official docs and raw docs.

She takes the five confirmations first, then tests, diagnoses and verifies against documentation.